**We have separate staging and production workspaces. Can both share one `claude-lock.json`?**

No, keep one lockfile for each organization or workspace. The lockfile that `ant apply` writes records where your Claude API resources live, and the command refuses a lockfile whose organization or workspace doesn't match the credentials in use.

By default the `ant` CLI searches upward from the current directory for the lockfile. `--lock-file <path>` skips that search and uses the file you name, so each workspace can have its own (the path below is just an example):

```bash
ant apply --lock-file staging/claude-lock.json .
```

Run it with credentials for the workspace recorded in that file.